A registry abstractor at a hospital notices that the software keeps filling one field wrong, and she knows why: the notes in her cases record that finding in a way the tool misses. She wonders whether explaining this will change anything.

In Lighthouse, Carta Healthcare's clinical data abstraction platform built on Claude, it does. Clinical data abstraction means turning patient records into data ready for a clinical registry. When an abstractor finds that a specific registry data point isn't being extracted correctly, her account of the cause becomes a direct input to how Claude handles that field. That account covers the edge cases, the documentation patterns, and whatever the prompt is missing. Prompting is the mechanism through which clinical expertise shapes Claude's reasoning on the platform, so her explanation feeds the instructions Claude works from for that data point.